A crop-rotation planner for small farms types its history as `Anthropic.MessageParam[]` and calls `client.messages.create`. Growers' chats now run all season, and the developer asks what must change in the TypeScript to have old context summarized on the server.

That feature is compaction, and because it is in beta (on Fable / Mythos 5/5.1/5.2, Opus 4.6+ and Sonnet 4.6+), the code moves to the SDK's beta side. The call becomes `client.beta.messages.create` with `betas: ["compact-2026-01-12"]`, the history becomes `Anthropic.Beta.BetaMessageParam[]`, and text blocks are typed `Anthropic.Beta.BetaTextBlock`.

```typescript
const messages: Anthropic.Beta.BetaMessageParam[] = [
  { role: "user", content: "What should follow beans in field 3?" },
];

const response = await client.beta.messages.create({
  betas: ["compact-2026-01-12"],
  model: "claude-opus-5-6",
  max_tokens: 16000,
  messages,
  context_management: { edits: [{ type: "compact_20260112" }] },
});

const textBlock = response.content.find(
  (b): b is Anthropic.Beta.BetaTextBlock => b.type === "text",
);
```

The full `response.content` is then appended to the history so that any `compaction` block is preserved.